A legal operations specialist installs Anthropic's privacy-legal plugin from the anthropics/claude-for-legal repository, reads that the policy check is weekly, and expects a report to appear the following Monday. Nothing arrives.

The policy-monitor skill is meant to run weekly, but it does not start itself. Scheduled execution requires a scheduled-tasks integration, and that integration is not bundled with the plugin. The skill instead tells users to set up a recurring reminder in their own scheduler, whether a calendar, a task manager or CI, to run this command each week:

```
/privacy-legal:policy-monitor
```

With no argument, the command runs sweep mode, which scans the outputs folder for files saved since the last sweep and compares approved practices with the privacy policy. The specialist can add a weekly calendar entry and run the command when it comes up.